Someone at a wedding-planning platform wrote a check that treats an empty on/off value as "off" when summarizing Claude's Slack channels. The developer reviewing the code doubts that reading.

The data comes from the Claude Tag API, which manages Claude Tag (Claude as a Slack teammate) and is in beta for Claude Enterprise organizations. On a `slack_channel` object, `settings` contains only the values stored on that channel, not those it inherits. The `sources` field names the level that each stored value comes from.

A `null` in `enabled` therefore does not mean off. It means the channel inherits whether Claude is on, and a channel inherits from its workspace, which inherits from the organization's Slack defaults. To report the real state, the check should read what applies in the channel instead of inferring it from `settings`.